A Claude Code artifact, a live web page that updates as a session works, can serve both on-call staff and managers, according to ideas Anthropic published on June 18, 2026. For SRE and on-call engineers, Anthropic suggests an incident page that grows during the investigation and becomes the postmortem. For engineering managers, it suggests a page of what actually shipped, built from the merged pull requests (PRs).